The same server that once linked Claude to a moving company's truck dispatch board will be reused for a new setup later. The old link is already archived, and the administrator is inclined to leave its files where they are, along with a backup copy on another disk.

Removal of an MCP tunnel in Claude Enterprise has one step after archiving: deleting the stored credentials on every install. The reason is reuse. With the credentials deleted, a new install doesn't use the old certificate authority (CA) again.

On Docker Compose, the administrator deletes the install's `data/` directory by its full path. On Kubernetes, he deletes the install's Secrets. Either way, he uses that install's own cluster context, name and directory.

The backup has its own condition. He deletes any backup of these credentials when no install uses the CA.